The cost report for a ferry-ticketing company's repair agent looks great: each run on Claude Fable 5.2 is cheap since replies were kept short. The merge queue, however, is nearly empty. The lever is the output cap, the most tokens the model may write in one turn. In Anthropic's internal repository-task benchmark, where a turn that reached the cap ended its attempt, Fable 5.2 ran at `high`, its Messages API default, with 133 tasks scored per cap. At 16,384 tokens it solved about 20% (19.5% and 21.1% in two runs) for $6 USD per attempt at list prices. At 64,000 it solved 77.4% for $19 USD per attempt. A 128,000-token cap gave 78.2%; that figure and the 64,000 one are single runs. Testing 64,000 and comparing cost per solved task is the next step.